Capital Group, an investment firm, has a plugin listed in the Claude Marketplace at claude.com/marketplace/plugins/capital-group. The plugin gives access to Capital Group's latest investment thinking inside Claude, under the tagline "Investment and portfolio insights, right in your workflow." One condition applies to using it: the user needs a Capital Group Capital Ideas Pro account.